Refreshing a 5-minute prompt cache with extra requests beat the 1-hour cache by about 4.5% to 19% on Claude Fable 5.2 in two tested patterns: 10% of turns paused, and a 6-minute wait before each turn. It took a 45-minute wait before each turn to reverse the result, and the margin was about $0.12 USD over a 5-bug-report session. Hence the rule for Claude Fable 5.1 and Claude Fable 5.2: keep-alive requests for pauses of minutes, and the 1-hour duration when pauses approach an hour and few exceed it.